An investor relations officer keeps raw company figures on one tab and a presentation table on another. She is tired of retyping numbers between them, and she also wants values displayed as neat percentages or with commas.

The comps-analysis skill in Anthropic's financial-services GitHub repository, which teaches Claude to build comparable company analyses, covers both needs in its formula reference:

```excel
='Sheet1'!B7             // Reference another sheet
=VLOOKUP(A7, Table1, 2)  // Lookup from data table
=INDEX(MATCH())          // Advanced lookup
=TEXT(B7, "0.0%")        // Format as percentage
=TEXT(C7, "#,##0")       // Thousands separator
```

The first formula pulls cell B7 from another sheet. VLOOKUP looks up a value from a data table, and INDEX combined with MATCH serves for advanced lookups. The two TEXT formulas format a value as a percentage or add a thousands separator. References suit her case because the skill counts hardcoding numbers into formulas as a common mistake.